**A Claude Code hook whose `continue` and `systemMessage` fields are ignored**

Returning `continue` or `systemMessage` has no effect on one Claude Code hook event: both are thrown away, while `displayContent` is applied to the on-screen text. A handler for this event also cannot stop the assistant message, and the transcript and the content Claude receives stay untouched by it. The event is MessageDisplay, which affects rendering only and carries no decision control.